**A setting to turn back after an Argo CD setup rerun**

Teams using their own certificate authority (CA) with a Claude Enterprise MCP tunnel on Argo CD have a final task once setup has run again: restoring a value to `true`. The rerun begins by making that value `false`, followed by a full sync. When the previous sync failed, the new one is started in the manner given by the fix titled "An Argo CD sync fails at setup". The value in question is `setup.skip`, written as `setup.skip: false` for the rerun.